**I finished a Claude Code session ten minutes ago and it's missing from the analytics endpoint. Is something broken?**

Probably not. The Claude Code Analytics API makes metrics available with a delay of up to 1 hour, which keeps the data consistent. A session that ended ten minutes ago is well inside that window, so query `/v1/organizations/usage_report/claude_code` again later.

The delay matters for scheduled jobs too. The API returns daily aggregates for the UTC date given in `starting_at`, so a job that runs right after that day ends may miss the latest activity. Leaving at least an hour after the end of the UTC day allows for the delay. A dashboard built on this API should not be treated as a live view.